**A shortcut to avoid when restricting Claude Code gateway sessions**

An administrator who wants to cut features from Claude Code sessions behind an LLM gateway might look for a single switch in place of several managed settings keys. One variable seems to fit, but it leaves WebFetch enabled, disables the auto-updater as well, and switches off only a portion of the features that the keys address. That variable is `CLAUDE_CODE_DISABLE_NONESSENTIAL_TRAFFIC`. Don't use it as a replacement; the managed settings keys are the way to restrict features for these sessions.